**`adds` in a `group_settings` entry**

`adds` is an optional field on an entry of `group_settings`, the per-group policies in the Admin API's `desktop_config` document for Claude Desktop. By default, a `plugins.marketplaces` list in the entry's `config` replaces the organization-wide marketplace list for that group. Setting `adds` as shown, in that entry, gives the group the marketplaces from both lists instead:

```json
"adds": ["plugins.marketplaces"]
```